**Q: Microsoft Foundry, hosted on Anthropic: is on-demand compaction there, and for which models?**

Yes, as a beta through the Messages API. On-demand compaction lets your application decide when Claude summarizes a conversation, by sending the `compaction` parameter with the `compact-2026-09-04` beta header.

Microsoft Foundry (hosted on Anthropic) supports it on Claude Fable 5.2, Claude Mythos 5.2, Claude Fable 5.1, Claude Mythos 5.1, Claude Fable 5, Claude Mythos 5, Claude Opus 5.6, Claude Opus 5.5, Claude Opus 5, Claude Opus 4.8, Claude Opus 4.7, Claude Opus 4.6, Claude Sonnet 5.6, Claude Sonnet 5.5, Claude Sonnet 5, Claude Sonnet 4.6 and Claude Haiku 5.5. That list applies to Anthropic hosting specifically, and Foundry hosted on Azure covers fewer models.